A film archive is repointing its catalog-search host at a different, existing tunnel that already shows two active certificates in the Claude Console. The engineer has re-run provisioning many times without side effects and assumes this run will be the same.

It won't be. For MCP tunnels on Claude Platform (research preview) with programmatic access, `setup init` is idempotent over the `data/` directory: an ordinary re-run reuses the stored tunnel ID and certificate authority (CA) and never creates a second tunnel. Only two situations make it generate and register a new CA: `data/` is empty, or `TUNNEL_ID` has changed. Her change is the second one, so the cap of two active certificates applies. With both slots filled, she revokes one certificate in the Console first, then runs:

```bash
export TUNNEL_ID=tnl_...
docker compose run --rm setup
```